To find a closed matter, which remains readable though no longer active, look in `matters/_archived/<slug>/`, where `<slug>` is the matter's identifier. An open matter is in `matters/<slug>/`, and the profile for the whole practice is the `CLAUDE.md` file beside the `matters` folder. All three paths are relative to `~/.claude/plugins/config/claude-for-legal/privacy-legal/`. This is the storage layout that the matter-workspace skill uses in privacy-legal, the Privacy Counsel Plugin of Anthropic's claude-for-legal GitHub repository.